**My research agent follows leads wherever they go, so I can't enumerate sites up front. Is there a Managed Agents setting that opens up just web search and fetch?**

When the sites can't be listed ahead of time, the alternative networking mode is `unrestricted`, and it is broader than what you're asking for. In a Claude Managed Agents environment, `limited` networking confines `web_search` and `web_fetch` to the hosts in `allowed_hosts`. The `unrestricted` mode gives the whole sandbox full egress, meaning outbound network access, and that applies beyond the web tools.

If you take that mode, keep secrets and sensitive files out of the sandbox. When you are setting up the environment for someone else, offer `unrestricted` along with this warning and let them decide. The agent still needs `web_search` and `web_fetch` set to `enabled: true` to read live data.